# Worked example: translating an HTTP caching habit into MCP fields

A developer who is used to REST APIs wants a Model Context Protocol (MCP) server's `resources/read` result, which depends on the authenticated user, to stay fresh for two minutes. Her first idea is to set an HTTP `Cache-Control` header with `max-age` at 120. SEP-2549, "TTL for List Results", a Final MCP proposal created 2026-04-09, leads to a different answer. It is a historical record, and the current MCP specification has the authoritative requirements.

**Location.** The lifetime goes in the JSON response body as `ttlMs`. HTTP headers may not be available on stdio or on pluggable transports, and MCP is transport-agnostic, so only a body field behaves the same way everywhere.

**Unit.** Copying 120 into `ttlMs` would give 120 milliseconds. HTTP `Cache-Control: max-age`, DNS TTL and the `maxAge` of GraphQL `@cacheControl` all count integer seconds, whereas `ttlMs` counts integer milliseconds. In that respect it resembles gRPC's `grpc-retry-pushback-ms`, a retry hint with a different purpose but a similar pattern. Two minutes is 120000.

**Scope.** She cannot omit `cacheScope`, the field that controls who may cache the response. It is required because older servers have no safe default, and an explicit declaration keeps user-specific data from being cached unintentionally. Her result varies by user, so the value is `"private"`.

The caching fields that she adds to the result are:

```json
{
  "ttlMs": 120000,
  "cacheScope": "private"
}
```

**A bug to avoid.** Suppose she later computes the lifetime as an expiry time minus the current time and sends `-500`. Clients SHOULD ignore a negative integer and act as if it were 0, so the result would be immediately stale.